# Backlog grooming: five tickets mapped to Claude API endpoints

An online bookstore's engineers went through their open tickets and recorded which part of the Claude API each one needs, along with its beta status.

**Ticket 1: tag the whole back catalog by genre.** Nobody waits on these answers, so the Message Batches API fits. `POST /v1/messages/batches` works through large volumes of Messages requests asynchronously and cuts their cost by 50 percent.

**Ticket 2: reuse the house style guide in many calls.** The Files API exists for uploading a file and using it across multiple API calls. `POST /v1/files` and `GET /v1/files` are its endpoints.

**Ticket 3: maintain a custom agent skill for writing blurbs.** Custom agent skills are created and managed through the Skills API, with `POST /v1/skills` and `GET /v1/skills`.

**Ticket 4: define a catalog-cleanup agent that several teams share.** Claude Managed Agents keeps agent configurations reusable and versioned through the Agents API (`POST /v1/agents`, `GET /v1/agents`). This API is in beta.

**Ticket 5: run that agent in a sandbox.** Two more beta APIs are involved. The Environments API configures the sandbox template (`POST /v1/environments`, `GET /v1/environments`). The Sessions API runs the stateful session in a managed cloud sandbox through `POST /v1/sessions` and exposes an event stream at `GET /v1/sessions/{id}/events/stream`.

The team labeled tickets 4 and 5 "beta", since the Agents, Sessions and Environments APIs are all in beta and beta features are accessed with beta headers. Tickets 1 to 3 got no such label, because Message Batches, Files and Skills are not listed among the beta APIs.